**Q: Setting editing aside, what tools does the Tella connector have for creating videos, organizing them and sharing them?**

The Tella connector brings a user's Tella video library into Claude, and its Claude marketplace listing names the tools that it provides. For creating and adding content, these include `create_video`, `create_source` and `add_library_item`.

Playlists are covered by `create_playlist`, `delete_playlist` and `add_video_to_playlist`, while playlist groups have `create_playlist_group` and `delete_playlist_group`. The tag tools are `create_tag`, `delete_tag` and `add_video_tag`. For sharing, the list includes `add_collaborator_to_video`.

A user manages the library by asking Claude in plain language, for instance to create a playlist and add a video to it.